**Q: Before I script this: a colleague told me that ads pushed to Meta from the QuickDesign CLI arrive paused rather than live. Is that accurate?**

Your colleague is right. The QuickDesign CLI's `meta publish` command publishes designs as Meta ads in the PAUSED state. Its form is:

```text
meta publish --account … --page … --design … [--wait]
```

You supply the account, page and design, and `--wait` is optional. Publishing runs as a job, and `meta publish-status <jobId>` polls it. The related commands `meta accounts` and `meta pages` show which ad accounts and Facebook pages are connected.